**Q: I came across something called legal-response in Anthropic's knowledge-work-plugins repository on GitHub. What is it for?**

It is a skill in the Legal Productivity Plugin, the plugin for in-house legal teams in anthropics/knowledge-work-plugins. You invoke it as a slash command:

```
/legal-response [inquiry-type]
```

It generates a response to a common legal inquiry from configured templates, customized with the details of the situation. Built-in escalation checks catch situations that should not receive a templated reply. The skill states that it assists with legal workflows but does not provide legal advice, and that qualified legal professionals should review generated responses before they are sent, especially for regulated communications.